**Q: I'm new to administering Claude Code. If the Anthropic API goes down, do my developers keep our server-managed settings or lose them?**

The outcome depends on the cached copy that Claude Code keeps of your server-managed settings (the policy your Team or Enterprise organization delivers from Anthropic's servers).

- **Cache present and unexpired:** Claude Code applies the cached settings, with some exceptions.
- **Cache expired or missing:** a session on a saved Team or Enterprise claude.ai login usually can't start. A session that does start can run without server-managed settings until a fetch succeeds.

Two setups are stricter: with `forceRemoteSettingsRefresh: true` or a Claude apps gateway sign-in, the CLI exits at startup even with a cached copy, except for `claude auth` subcommands.